Operators of a municipal library's chat desk plan to put their reference agent on hold now and then. The C# front end compares each session's state to plain text values, and the developer wants to know what will happen during a hold.

On a self-hosted Claude Managed Agents server, an agent can be paused, and the pause changes two things. First, the `status` of the agent's open sessions becomes an object instead of a string. The field is `Status` in C# and Go. Code that assumes a string needs a branch for the object form.

Second, while the agent is paused, new sessions, messages and tool confirmations return a `400` error. The front end should expect that response when a patron opens a chat, sends a message or approves a tool call during the pause.